**A progress bar that overshoots**

A language flashcard app has Claude produce illustration images, and its sync step takes the expected byte count from a directory listing Claude printed in the sandbox. Each download runs slightly past 100 percent and is then rejected as the wrong size.

The extra bytes are expected. On the Claude API, supported image, video, and audio files from the code execution tool carry a C2PA Content Credential when downloaded through the Files API. This signed manifest, embedded in the metadata, adds a few kilobytes, so both the size and the checksum differ from the file inside the container. The visible content is the same.

The app should measure and hash the downloaded copy instead of comparing it with container figures. Text files, PDFs, and office documents aren't signed and receive no manifest.